# Worked example: the first two requests of a Tesla initiation report

An analyst wants an initiation report on Tesla and uses the initiating-coverage skill from the equity-research plugin in Anthropic's financial-services GitHub repository. The skill handles a single task per request, so the analyst plans on five requests and a review after each.

The first request asks for Company Research:

```
"Use initiating-coverage skill, Task 1 for Tesla"
```

When the Company Research Document arrives, the analyst compares it with the skill's specification. Its length should be 6,000-8,000 words. There should be 3-4 executive bios of 300-400 words apiece, 5-10 competitors analyzed, and 8-12 risks in 4 categories. Sections on company overview and history, products and services, the industry, and TAM (total addressable market) sizing should all be present.

After that review, the analyst requests Financial Modeling:

```
"Do Task 2 of initiating-coverage for Tesla"
```

The skill has Claude pick an approach first. With no prepared file from the analyst, Option A applies, which is the most common route: extracting 3-5 years of data from a 10-K or financial statements, with all line items from the three statements. Had the analyst supplied a file with 3-5 years of income statement, cash flow and balance sheet data, Option B would apply.

In the resulting Excel model, the analyst counts rows. The Revenue Model tab should show 20-30 product rows and 15-20 geography rows. The Income Statement tab should list 40-50 line items, with 3-5 years of history followed by 5 projected years. Three further requests, for Tasks 3, 4 and 5, remain.